# Troubleshooting: new conversations in Unified Claude (Claude Desktop on 3P)

With Unified Claude on in Claude Desktop on third-party platforms (3P), a message sent from the home screen starts a task, and the user doesn't pick between chat and task beforehand. A task is a conversation in the Claude tab that gives Claude more tools than a chat does, such as creating and changing files in attached folders and creating scheduled tasks. The symptoms below trace back to the app version, the device, or the network.

**The message started a chat instead of a task.** Check the version and the device, because earlier versions start a chat in two cases:

- Before Claude Desktop 20.3155.0, on a device where the app finds that Claude's virtual machine can't run.
- Before Claude Desktop 20.10192.0, on a Windows device with the legacy `.exe` install.

**A task started, but Claude can't run shell commands.** One cause is a device without Claude's virtual machine. On such a device, the user gets tasks without shell commands.

**A large download begins with the user's first new conversation.** While Unified Claude is on, a device that can run the virtual machine needs the VM workspace bundle. If the bundle is missing, the device downloads it from `downloads.claude.ai` when the user starts their first new conversation. The download is more than 1 GB.

**That download fails.** Look for a proxy or firewall that limits downloads on your network. Such a network needs changes that allow the device to get the bundle from `downloads.claude.ai`.